**Why a skill in a parent folder is found**

A skill stored in `.claude/skills/` one or more levels above the working directory is still available to a Claude Agent SDK session, provided that folder is no higher than the repository root. Skills in `<cwd>/.claude/skills/` and your personal ones in `~/.claude/skills/` are available as well. This happens because the SDK's default `query()` options load the user and project setting sources.